**Q: How can Claude tell that I've filled in my tunnel token if it isn't supposed to display it?**

In the mcp-tunnels plugin's `/create-docker-mcp-tunnel` command, Claude writes a placeholder into the `.env` file of the deployment directory (`$DIR`), and you replace it with the secret token for your Anthropic MCP tunnel. Claude then uses a quiet `grep` that checks whether the value starts with `eyJ` without printing it:

```bash
cd "$DIR" && grep -q '^TUNNEL_TOKEN=eyJ' .env && echo "token looks set" || echo "token NOT set — edit .env"
```

After that, the `.env` values are loaded into the current shell for the OpenSSL and config steps. This line echoes only the domain:

```bash
cd "$DIR" && set -a && . ./.env && set +a && echo "domain: $TUNNEL_DOMAIN"
```